**Block essential telemetry and Block nonessential telemetry**

The **Telemetry & updates** page under **Organization settings > Desktop 3P** in the Enterprise Admin Console has two blocking fields that Claude Code in the terminal follows. With **Block essential telemetry**, Claude Code sends no error reports. With **Block nonessential telemetry**, Claude Code's automatic updates are turned off, and so is the `/feedback` command.